During an on-call night at a game studio, Mei notices that an agent job on the studio's own machines is acting on the wrong build. She wants it halted at once and has no interest in an orderly wind-down.

The Claude API's beta Stop Work endpoint covers this through its single body parameter, `force`. It is an optional boolean with a default of `false`. When it is `true`, the work item (a unit of work in a self-hosted environment) is stopped immediately, without graceful shutdown:

```bash
curl https://api.anthropic.com/v1/environments/$ENVIRONMENT_ID/work/$WORK_ID/stop \
    -H 'Content-Type: application/json' \
    -H 'anthropic-version: 2026-10-21' \
    -H 'anthropic-beta: managed-agents-2026-04-01' \
    -H "Authorization: Bearer $ANTHROPIC_API_KEY" \
    -d '{"force": true}'
```

Had Mei left `force` out, the same request would have started a graceful shutdown.